Omar is designing a database table to mirror his company's agent sessions and needs to know which columns to create. For Claude Managed Agents on Amazon Bedrock, the beta List Sessions endpoint (`GET /anthropic/v1/sessions`) returns items in a `data` array, and each one has these fields: `type`, `id`, `agent`, `archived_at`, `created_at`, `created_by_me`, `resource_arn`, `resources`, `status`, `title`, `updated_at` and `usage`.

A few details shape his schema. The `type` is always `"session"`. The `id` starts with `sesn_`, as in `sesn_011CZkZAtmR3yMPDzynEDxu7`, and is at most 64 characters long, so a 64-character column holds it. The `title`, a human-readable name such as `"Claim 2291"`, is null until someone sets it, so that column must accept nulls. So must the columns for `archived_at`, `resource_arn` and `usage`.